**Q: I'm scripting the Code Modernization plugin with `claude -p`, and the long steps don't finish. What am I missing? Also, how do I approve a step with no interactive prompt?**

When the Code Modernization plugin for Claude Code is scripted with `claude -p`, long steps run as background workflows, and a headless session stops waiting for background work after 10 minutes. Set this variable so that `extract-rules`, `harden` and the other fan-out steps, which start many agents, can finish:

```
CLAUDE_CODE_PRINT_BG_WAIT_CEILING_MS=0
```

As for approvals, you answer a step's approval gate by resuming the session with `--resume`.